**Credentials and client copies on Google Vertex from Python**

Supplying credentials as an argument became an option for Google Vertex users of the Anthropic Python SDK on 2024-06-26 with version 0.30.0. Two weeks later, on 2024-07-10, version 0.31.0 brought `copy` and `with_options`. Both additions came after the private beta had ended in version 0.21.0 (2024-03-19), and both applied to the SDK's Vertex client.